Six ground rules are the only fixed part of `/claude-api latency-optimize`, the claude-api skill's workflow for reducing time per completed task on the Claude API. They are fixed because they protect the result, and they apply whichever way the user chooses to work. Everything outside them belongs to the user: which changes are examined, how deep the work goes, how often to check in, what form the answer takes and when to stop.